**Worked example: reading a role's effective access**

An administrator at a Claude Enterprise organization (the only kind with access to the Claude API's RBAC Roles API) calls List RBAC Role Permissions for one role. Three rows come back, summarized here:

| Row | `resource.type` | `action` |
|---|---|---|
| 1 | `organization` | `capability_access_all` |
| 2 | `connector_tool` | `always_allow` |
| 3 | `connector_scope` | `grant` |

*Does the role have `chat`?* Yes. No row names `chat`, but row 1 is a blanket capability-access mode, and `capability_access_all` grants every product-feature entitlement with one exception. A report that listed only individually named features would under-report this role, so a blanket row should be read as granting each product-feature entitlement it covers.

*Does it have `inference_hooks_inspection`?* No. That entitlement is the exception. A role holds it only through a permission row of its own, and none appears here.

*Does row 1 confer model access?* No. `capability_access_all` does not grant model-access entitlements.

*What would change if row 1 were `capability_access_all_ga`?* The role would receive a narrower set: those entitlements from `capability_access_all` that are for stable features. Membership of that set is whatever it is when the permission is checked. Model-access entitlements would still be excluded.

*What does row 2 mean?* A `connector_tool` grant carries a tool-access action, either `use` or `always_allow`. This role has `always_allow` on the single tool that the row's resource identifies.

*What does row 3 mean?* The action `grant` is the scope action. It says that the role may receive the OAuth scope named in the row when tokens are minted for that connector.